**Q: I'm curious why the Relationship Signals section in `/pre-meeting` ignores CRM tasks. What does it draw on instead?**

The `/pre-meeting` skill in the Claude for Financial Advisors plugin fills that section of the prep doc first from the meeting-intelligence tool's AI results, summaries and insights (when the connector exposes them). Next come CRM freeform notes fields, such as meeting notes and "notes" or "comments" on the contact or household record. CRM structured task or action-item fields are never used. The skill's reasoning is that task fields track what's due, not what's true about the relationship, and are used inconsistently across RIAs (registered investment advisers). It adds that a CRM with an empty task list can still have a rich notes field.